With the Circleback plugin for Claude Code, a user can do four things: access meeting transcripts, search through emails, look up calendar events, and find information about people and companies they have interacted with. The plugin's Claude marketplace listing says that all of this happens without the user leaving their development workflow.